**Giving a Kotlin MCP chatbot access to Claude**

Calling Claude from the Kotlin chatbot in the Model Context Protocol (MCP) tutorial "Build an MCP client" takes a credential, namely an Anthropic API key. Obtain one from the Claude Console, and make sure it stays secure once you have it. The key is then set in the shell with a single `export` command, under the variable name `ANTHROPIC_API_KEY`:

```bash
export ANTHROPIC_API_KEY='your-anthropic-api-key-here'
```